**Q: I asked Claude to set up a routine from a conversation in Claude Code on the web, and besides confirming it, Claude told me the routine has no connectors. Did the creation fail?**

That message is an added heads-up, not a sign of failure. The Claude Code 2.1.268 release notes (September 10, 2026) improved routine creation from a conversation in Claude Code on the web. When the new routine has no connectors, Claude says so and explains how to add them, whereas previously it only confirmed the routine. If your routine needs connectors, follow the steps Claude gives for adding them.